**I remember Claude Code pulling every git submodule when it clones a plugin marketplace, which is why ours with giant submodules always times out. Are we stuck with that?**

That behavior belongs to versions before v2.1.295, so update Claude Code. Those earlier versions fetch all of a marketplace repository's submodules, and that alone can consume the 120 seconds a clone gets by default, ending in `Git clone timed out after 120s`. From v2.1.295 onward, Claude Code fetches only the submodules that hold plugin files. When large submodules are what pushes a marketplace clone past the limit, moving to v2.1.295 or later is the fix.